**Where does `user_profile_id` go in the leaf JSON? Appended at the end, since it was added later?**

It is sorted with all the other keys. Leaves in the Access Transparency transparency log (beta) use RFC 8785 canonical JSON: object keys sorted, no insignificant whitespace, and minimal string escaping. No numbers appear anywhere in a leaf.

The optional `user_profile_id` lands after `type` and before `workspace_id`. A version `0x02` leaf that carries it has 12 keys, the 11 required ones plus this one. This fragment shows how such a leaf ends:

```json
"type":"anthropic_access","user_profile_id":"uprof_01H7Z9W1CEpdPaGUP2rbg1XD","workspace_id":"wrkspc_01PaGUP2rbg1XDh7Z9W1CEpd"}
```

Sorting also applies inside the nested objects, so `actor` lists `email_address` before `type`.